A sell-side analyst at a mid-sized brokerage has been told that her desk will start covering a new industrial company next quarter, and she must produce the firm's first full research report on it. She wants to know whether Anthropic's financial-services tooling has something made for that job.

It does. Anthropic's GitHub repository anthropics/financial-services, titled Claude for Financial Services, bundles skills, slash commands and data connectors into vertical plugins. Its equity-research vertical plugin includes a command called `initiate`, defined in `plugins/vertical-plugins/equity-research/commands/initiate.md`. The file opens with this header:

```
---
description: Create an initiating coverage report
argument-hint: "[company ticker]"
---
```

The description matches her task. The repository's README warns that its agents draft work product for review by a qualified professional and make no investment recommendations, so she remains responsible for verifying the report.